While reviewing a pull request, Tomás, a site reliability engineer at an online retailer, sees that a colleague has pointed an existing rule-to-workspace link at a different workspace. He wants to know whether Terraform will edit the link or rebuild it.

It will rebuild it. In the Anthropic Terraform provider (`anthropics/anthropic`, in public beta), the `anthropic_federation_rule_workspace` resource has two required arguments, both Strings:

- `federation_rule_id` is the ID of the federation rule.
- `workspace_id` is the tagged ID of the workspace to enable the rule for.

Neither argument can be updated in place. Changing either one replaces the resource, which means Terraform destroys it and then re-creates it. The colleague's edit to `workspace_id` therefore causes a replacement, and an edit to `federation_rule_id` would do the same. Tomás notes this in his review so the team expects a destroy and re-create.